Keeping a Claude Code installation from updating by any route, even when someone types `claude update` by hand, called for a control stricter than `DISABLE_AUTOUPDATER`. Version 2.1.118, released on April 23, 2026, added one that shut off every update path completely. The environment variable for this full block was named `DISABLE_UPDATES`.